A stargazing-planner team sees five folder-like prefixes in its S3 bucket and wonders which ones hold its own work and whether Anthropic could alter those files. The bucket is customer-owned storage for Enterprise Frontier Safeguards (EFS, in beta) on Claude Platform, receiving Transcripts and Safety Cases. Each kind of file has a prefix and a writer:

| Prefix | Contents | Written by |
| --- | --- | --- |
| `transcripts/` | Transcripts | Anthropic |
| `review-cases/` | Safety Case files | Anthropic |
| `review-summaries/` | Safety Case files | Anthropic |
| `review-notices/` | Safety Case files | Anthropic |
| `review-responses/` | The team's responses | The team |

That last prefix answers the second question. No Anthropic role can write, change, or delete the files under `review-responses/`.